**"Delete what Claude has learned about my writing" before Office identifies the user**

"Delete what Claude has learned about my writing" in Claude for Outlook can finish only partly if Office has not yet told the add-in which user is signed in. In that state, the add-in cannot tell whether data stored under an earlier Office identity is this user's. If that identity has data, the add-in leaves it and says that some of it could not be deleted. The user can close and reopen the add-in, then delete again.